**Q: I heard the progress reminder eliminates long silences but costs extra. True?**

**A:** Neither half matches Anthropic's results. Anthropic tested the reminder on Claude Opus 5.5 with coding tasks. The share of tasks containing a long silent stretch dropped by roughly half, which is a reduction and not an elimination. Cost didn't change measurably. The reminder in question is a turn-scoped system message, a `system` entry with `"clear_at": "next_user_message"` that lasts until the next user message. An application appends it after the tool results once Claude has gone several steps without showing the user anything. The pattern is in beta on the Claude API, and those test results are for Claude Opus 5.5.